**Picking "All sources cleared" in /chronology still leaves the work-product marking on the output, yes?**

Yes. Posture A, "All sources cleared", is one of three answers to the privilege question that the claude-for-legal `/chronology` skill asks before extraction. Choosing it means that you have already screened the sources for privilege yourself, so the skill has Claude extract events without attaching privilege flags to the entries. The resulting chronology is in what the skill calls a discovery-ready posture, but it is still marked work product. Only the per-entry flags are omitted under posture A.